# Troubleshooting: the Spring AI Java MCP chatbot does not start or connect

These checks apply to `brave-chatbot`, the Java example that joins Claude to the Brave Search Model Context Protocol (MCP) server through Spring AI.

**Confirm the toolchain.** The example requires Java 17 or higher, Maven 3.6+ and npm. Installing npm also installs `npx`, the command that the server configuration uses.

**Confirm the directory.** After `git clone https://github.com/spring-projects/spring-ai-examples.git`, work from `spring-ai-examples/model-context-protocol/web-search/brave-chatbot`.

**Confirm both keys.** An Anthropic API key and a Brave Search API key are required. Export them as `ANTHROPIC_API_KEY` and `BRAVE_API_KEY`, and keep the two values secure.

**Inspect the stdio server definition.** Compare `mcp-servers-config.json` with the expected content. The entry belongs under `mcpServers`, and the `env` value below is a placeholder for your own Brave key.

```json
{
  "mcpServers": {
    "brave-search": {
      "command": "npx",
      "args": ["-y", "@modelcontextprotocol/server-brave-search@0.6.2"],
      "env": {
        "BRAVE_API_KEY": "<PUT YOUR BRAVE API KEY>"
      }
    }
  }
}
```

**For a remote server, look for a connection URL.** Remote MCP servers are reached over Streamable HTTP, which is configured with a property like this one:

```properties
spring.ai.mcp.client.streamable-http.connections.server1.url=http://localhost:8080
```

**Check the server's protocol version.** This client uses MCP 2025-11-25, as supported by the latest stable release of the MCP Java SDK. It connects to any server that accepts that version and cannot connect to one that accepts 2026-07-28 exclusively.